A custom Asana AI Teammate can be built without engineering resources or technical expertise, according to Arnab Bose, Asana's Chief Product Officer. The user describes the agent's role, gives it instructions and points it at the right projects in Asana. Bose offered two examples: a compliance team can stand one up to review submissions against regulatory checklists, and an HR team can build one to triage employee requests.